**Quizzes in "Building with the Claude API"**

The Claude Academy course "Building with the Claude API" includes 8 quizzes, a total that counts the Final Assessment as one of them. Quiz 1 of 8 is titled "Quiz on accessing Claude with the API" and is listed at 6 minutes. It follows the "Structured data" lesson and comes just before the "Prompt evaluation" lesson. The course also has a completion badge, which appears after the Final Assessment in the course outline.